`connector_domain_guard_enabled` reports whether only the enterprise's Claude accounts can connect a service by signing in to it with an email address on a verified domain. The restriction applies to supported connectors, and its admin setting is "Restrict verified-domain connectors to your enterprise". The Compliance API's `GET /v1/compliance/organizations/{organization_id}/settings` returns it only to API keys that are not restricted to a single organization, because it describes the whole parent organization. It is true only while the parent organization has a verified domain.